**My teammate's Python agent logs a traceback when a tool blows up. My TypeScript one logs nothing for the failed tool. Misconfigured?**

No, that's a difference between Anthropic's SDKs. When a tool run by the tool runner (the beta loop helper for Claude's tool calls) raises an unhandled exception, the Python SDK records the entire exception, stack trace included, through the standard `logging` module. Python is the only SDK that logs a failed tool.

In TypeScript, C#, Go, Java, PHP, and Ruby, do the logging yourself: catch the exception within the tool function, log it, and then either return a result or rethrow. The error result that the runner passes to Claude carries the message without the full trace.